**Q: The Claude Console said "Workspace settings updated." after I attached our key. Is there any evidence outside the Console that it's being used?**

Look in your cloud provider's audit log. After a customer-managed encryption key (CMEK) attached to a Claude Platform workspace takes effect, that log records the calls Anthropic makes to the key.

For an AWS KMS key, the key policy grants access to Anthropic's IAM role, `arn:aws:iam::915198916910:role/anthropic-cmek-client-us`, which is allowed `kms:Encrypt`, `kms:Decrypt` and `kms:DescribeKey`.

Separately, each check of the key in Claude, such as clicking **Verify**, leaves four access-denied errors in CloudTrail. They're expected and can be filtered out.